**A hotel booking assistant whose Claude warnings land in the wrong place**

At a hotel chain, the on-call team reads one log stream, produced by winston. Their booking assistant calls the Claude API from Node.js, and the SDK's messages keep showing up as loose console output that nobody watches.

That happens because the Anthropic TypeScript SDK (`@anthropic-ai/sdk`) writes to `globalThis.console` unless it is given something else. The `logger` client option swaps in the application's own logger:

```typescript
// appLogger is the winston logger that the service already uses
const client = new Anthropic({ logger: appLogger });
```

Most logging libraries work here, among them winston, pino, bunyan, consola, signale and @std/log; a logger that doesn't work can be reported by opening an issue. One exception remains: warnings about a deprecated model or `thinking` setting still go through `console.warn`, even with a custom logger set.